Two colleagues compare notes and disagree. One built a tiny recipe-conversion agent and says Claude Fable 5.2 ignores its helper-spawning tool. The other uses the model in a coding product and says it hands off work constantly. Both want to know which behavior to plan for.

Each is seeing something real, because the amount that Claude Fable 5.2 delegates depends on the harness (the prompts, tools and loop around the model) and on the tasks. A subagent is a separate agent that the main model starts for part of the work.

Anthropic's testing showed both ends. Given short tasks and a minimal subagent tool, Claude Fable 5.2 rarely started a subagent. Inside an agentic coding product whose prompts invite delegation, it delegated readily. To understand their own results, the colleagues can look at task length and at whether their system prompts, skills or agent files ask for delegation.